**My agent keeps pulling in enormous webpages and my input tokens balloon. Can I put a ceiling on how much of a page Claude reads?**

Yes. The Claude API's web fetch tool takes an optional `max_content_tokens` parameter that caps how much fetched content goes into the context. When a page is longer than the cap, the tool truncates it, which keeps token usage under control on large documents. The cap covers text content only.

```json
{
  "type": "web_fetch_20250910",
  "name": "web_fetch",
  "max_content_tokens": 100000
}
```

Managed Agents users have the same control: on Claude Managed Agents, `max_content_tokens` is accepted on the agent toolset's `web_fetch` entry.